# Letter to three regional engineering teams about a shared extraction feature

Colleagues,

Each of our teams receives order confirmations as loose text and copies order numbers, dates and amounts out by hand. I propose that we all adopt structured outputs from Claude Platform. The feature is built for this case: we attach a JSON schema to the request, Claude answers in that schema, and our code picks up the fields by name.

Your first question was whether running on different clouds rules out a common approach. It doesn't, because the feature has stable status on every platform we use.

The Dublin team works on AWS and has three entries to look at. Structured outputs are stable on Claude Platform on AWS, on Amazon Bedrock, and on Amazon Bedrock (bedrock-runtime).

The Singapore team uses Claude Models on Google Cloud, which comes in an Anthropic managed variant and a Google managed variant. Both carry the feature as stable.

The Toronto team deploys through Microsoft Foundry, where it is also stable. Our prototypes call the Claude API directly, and the status there is the same.

Several of you asked about the Fable and Mythos families for the trial. On the Fable side, structured outputs support `claude-fable-5`, `claude-fable-5-1` and `claude-fable-5-2`. On the Mythos side, the supported models are `claude-mythos-5`, `claude-mythos-5-1`, `claude-mythos-5-2` and `claude-mythos-preview`.

Please send me, by Friday, the fields that your team needs from an order confirmation, so that we can agree on one schema.

Regards,
Marta